**The monthly total for our app shows $207 against a $200 cap. How is that possible, and when do requests work again?**

An overshoot like that is expected in Linked billing (Claude Platform OAuth, beta), where a customer caps what your app can bill their Claude organization each month. Anthropic still serves the request that crosses the cap, and requests that are already running finish, so the total can end above the cap. The more requests run at once, the larger the overshoot can be. Later requests are refused with `linked_organization_spend_limit_reached` until 00:00 UTC on the first day of the next month. The customer can end the refusals sooner by raising or removing the cap.